**Routing Claude activity into security telemetry pipelines**

The Claude Compliance API, available to Claude Enterprise plans and Claude Platform customers, exposes an activity feed of events such as logins, admin actions, and configuration changes. Several partner integrations carry those events into a SIEM (security information and event management system) or a related pipeline.

Cribl treats Claude as a first-class telemetry stream. It ingests audit activity from both Claude Enterprise and Claude Platform into Cribl Stream over HTTPS, pulling authentication, chat interactions, file uploads, and administrative actions. Teams can then normalize, enrich, mask, and route that data with the rest of their observability and security pipelines.

Brava Security also moves data onward. It ingests the Claude activity feed and sends it to an organization's existing SIEM, data lake, and archive, where it is searchable for investigation. A single feed serves monitoring, insider risk, retention, and governance, and no custom collectors are needed.

Other integrations bring Claude data into a particular vendor's product. Datadog's Claude Compliance ingests audit logs from the Claude Platform, covering admin activity, API key lifecycle events, and authentication events for SIEM and compliance use cases. Elastic collects Claude audit and usage activity so that teams can detect security risks, support compliance requirements, and investigate AI-related incidents.

CrowdStrike adds response to collection. Its integration places Claude activity in the Falcon platform and provides real-time visibility, detection, and automated response through Falcon Next-Gen SIEM and CrowdStrike's Agentic SOAR. Further protection through Falcon AIDR and Falcon Shield is planned as a later extension.